Four severity levels and nine issue codes are offered for labelling a FHIR error in the `fhir-developer` skill, which is part of Anthropic's Claude for Healthcare plugin. The skill's resource examples reference writes the severities as `fatal | error | warning | information` and the codes as `invalid | required | value | not-found | conflict | exception | processing | security | business-rule`. A pair such as `"severity": "error"` with `"code": "required"` draws one value from each list. Both lists apply to the OperationOutcome resource.